**Q: The Dockerfile for the claude-cookbooks research agent lives in `hosting/`, so I should `cd` in there and run `docker build`, yes?**

No. The Docker build context, meaning the directory whose files the build can use, has to be the parent directory `claude_agent_sdk/` and not `hosting/`. The reason is that the image needs `research_agent/` and `utils/` alongside `hosting/`. Build it this way:

```bash
cd claude_agent_sdk/
docker build -f hosting/Dockerfile -t research-agent .
```

Here `-f hosting/Dockerfile` points Docker at the Dockerfile inside `hosting/`, `-t research-agent` tags the image, and the final `.` makes `claude_agent_sdk/` the context. The resulting image is shared by the local Docker, Modal and Kubernetes tiers of the hosting example.